Marco edits a file in his repository's `.claude/` folder. Claude's review passes, and on his other pull requests that meant one person was enough. This one still asks for two, and he suspects a bug.

His team enforces the Claude Approvals starter policy, and the result is intended. The changed file matches both of its rules:

```yaml
rules:
  - purpose: "A change takes two people. When Claude's review passes, one is enough and Claude approves."
    paths: ["**"]
    verdict: { claude: comments, seats: 2 }
    override:
      - { if: "claude/code_review = pass", verdict: { claude: approves, seats: 1 } }
  - purpose: "A change in a .claude folder takes two people."
    paths: ["**/.claude/**"]
    nested: inherit
    verdict: { claude: comments, seats: 2 }
```

When several rules match a file, Approvals takes the strictest of the verdicts that apply. The pattern `**/.claude/**` matches files under any `.claude/` directory, including the policy file `.claude/approvals.yml` itself. Marco needs two people despite the passing review.